Reviewing a colleague's pull request for a pre-call test page, Hana notices that the code starts diagnostics and then simply ends. She asks what should happen once the test is over.

The Zoom Probe SDK lifecycle closes with a tear-down and cleanup step, according to the probe-sdk skill in the Zoom plugin for Claude. It uses these calls:

```js
stopToDiagnose()            // or stopToDiagnoseVideo(stream?)
releaseMediaStream(stream)
cleanup()
```

Diagnostics are stopped with `stopToDiagnose()` or `stopToDiagnoseVideo(stream?)`, where the question mark shows that `stream` is optional. The media stream is released with `releaseMediaStream(stream)`, and `cleanup()` finishes the step. Hana's review comment asks for this fifth step to be added after the comprehensive diagnostics, so that the page follows the full lifecycle from initialization through cleanup.